**Questions and answers about the Control your Mac plugin**

*What can I ask Claude to do with Control your Mac?*

The plugin's marketplace listing makes this suggestion: "Try asking Claude to do things on your Mac, like controlling applications or changing system settings." Application control and changes to system settings are the two examples it names.

*How does the plugin carry out tasks on a Mac?*

It runs AppleScript, a scripting language, to automate tasks. The AppleScript commands are executed using `osascript`, and the listing describes the result as automation of tasks on macOS systems.

*How many tools does Control your Mac provide?*

It provides a single tool, and the tool's name is `osascript`. No separate tool is listed for applications or for settings, even though those are the two kinds of request that the listing suggests trying.

*Which operating system is it meant for?*

Control your Mac is described as a plugin for macOS, the system that runs on a Mac. The summary line, "Execute AppleScript to automate tasks on macOS", names that system directly.

*Where is the plugin listed?*

Its entry is in the plugins part of the Claude marketplace, at claude.com/marketplace/plugins/control-your-mac. That page has an "Add to Claude" link, which opens in a new tab.